`build-mcp-server` is a skill, at version 0.1.0, in the mcp-server-dev plugin of Anthropic's claude-plugins-official GitHub repository. It serves as the entry point for developing servers that use the Model Context Protocol (MCP). The skill questions the user about their use case, determines the right deployment model, picks a tool-design pattern and hands off to specialized skills. It decides among three deployment models: remote HTTP, MCPB (a local server packaged with its runtime) and local stdio.